**`gce-internal` Ingress and the Kubernetes objects of Claude apps gateway**

An Ingress of class `gce-internal` is the internal HTTPS front end for Claude apps gateway on GKE in the Google Cloud example deployment, a working example rather than a supported production setup. Behind it sit a Service and a standard Deployment that runs the gateway container. The Deployment carries three settings: `serviceAccountName: gateway`, which selects the Kubernetes service account bound through Workload Identity; the Secret Manager CSI driver, which mounts secrets as files at `/secrets`; and a readiness probe aimed at `GET /readyz`.